# Design note: what the server owns in MCP sampling with tools

**Scope.** This note concerns an existing Model Context Protocol (MCP) server on protocol version `2026-07-28` that uses sampling, meaning that it requests LLM generations through the client with `sampling/createMessage`. Sampling is deprecated as of that version. New implementations SHOULD NOT adopt it, and existing ones SHOULD move to direct integration with LLM provider APIs. Requests with tools MUST NOT go to clients lacking the `sampling.tools` capability.

**Tool execution.** A `tool_use` block is the LLM's request to call a tool. The client passes that response back, and the server performs the call. If the LLM asks for `get_weather` for Paris and for London, the server's code runs both lookups.

**Conversation history.** Each follow-up request restates the conversation in `messages`: first the original user message, next the assistant message containing the `tool_use` blocks, and last a user message containing the `tool_result` blocks. The `tools` array is included again.

**Rounds and request ids.** In the flow that the MCP specification illustrates, the client's first `tools/call` has id 1 and is answered with an `InputRequiredResult`. The client then repeats `tools/call` under a new id for each round. Id 2 brings the `tool_use` response, and id 3 brings the final response. One piece of work therefore spans several requests with different ids.

**Termination.** The server might set a maximum number of iterations. One way to end at that limit is to pass `toolChoice: {mode: "none"}` on the last iteration, which forces a final result.